**Which of Anthropic's roles look at `inventory/` in an EFS bucket?**

Two of them, `maintenance` and `verify`. Both IAM roles in Enterprise Frontier Safeguards (EFS, beta) customer-owned storage on Amazon S3 can list `inventory/` and read the bucket's configuration. They differ in what they open under that prefix: `maintenance` reads the inventory reports, whereas `verify` can read the inventory report manifests.

The `verify` role has a working area of its own as well. Under `verify/` it writes, reads and deletes test objects and their versions, and lists the object versions there. Its permissions on your bucket's KMS key are `kms:GenerateDataKey`, `kms:Decrypt` and `kms:DescribeKey`.